**`RULES` in the Python bootstrap server's `config.py`**

`RULES` is the table in `config.py` that the Claude in Office Python bootstrap reference server (Anthropic's anthropics/financial-services repository) uses to decide which skills and MCP servers an employee receives. Evaluation is first-match: the first rule that matches the caller wins. At the bottom of the table is a rule with an empty condition, which serves as the default.

```
when: {}
```